"Tight, raised on evidence" is an approach to Claude Enterprise spend caps for cases where usage is genuinely unknown, such as no history or new surfaces. Caps start tight, and every request for more counts as usage evidence for rightsizing the budget. Raising on evidence means re-basing the group's cap, the limit each member inherits, to observed usage once the first month supports it. It does not mean approving small increments again and again.